To see the limit that applies to each Claude Enterprise member and what they have spent so far this period, call `GET /v1/organizations/spend_limits/effective`. One configured limit is fetched by ID with `GET /v1/organizations/spend_limits/{spend_limit_id}`. A per-user override is set with `POST /v1/organizations/spend_limits` and cleared with `DELETE /v1/organizations/spend_limits/{spend_limit_id}`. These four calls form the spend limits resource, which is half of the eight endpoints that the Spend Limits API offers over its two resources.